Tomás teaches high school history, and by June his list of Claude projects is crowded with units he has finished: the French Revolution, the Cold War, a debate tournament from March. He has started typing "OLD" in front of their names so he can skip past them. Deleting feels wrong, because he may want to look at those lessons when the topics come around again.

Archiving fits his case. It is Claude's way to organize projects and clear clutter from the list, and it is especially useful for completed projects or ones that are on hold but may be needed for reference. Archived projects move to the bottom of the main projects list, and their conversations stay accessible. He opens a project, clicks the three dots ("..." button) in the upper right corner, and confirms.